**Worked example: four Google tokens against one federation rule**

A Cloud Run service calls the Claude API through Workload Identity Federation (WIF): it trades a Google-signed identity token for a short-lived Claude API access token. An Anthropic federation rule decides which tokens qualify. The service runs as `inference-worker@my-project.iam.gserviceaccount.com`, and its rule carries this `match` block:

```json
"match": {
  "audience": "https://api.anthropic.com",
  "claims": {
    "sub": "104892101234567890123",
    "email": "inference-worker@my-project.iam.gserviceaccount.com"
  }
}
```

The `sub` value looks meaningless because Google fills that claim with the service account's opaque numeric unique ID. The number has no stable prefix, so the rule states all of it in `claims.sub`. An exact match is the correct approach for Google tokens, and `subject_prefix` should never be used with them.

Suppose four tokens reach the exchange.

1. *The service's own token, requested with `audience=https://api.anthropic.com&format=full`.* The ID, the address and the audience all agree with the rule, so it matches.
2. *A token for the same service account, requested for some other consumer.* Its `aud` differs from the pinned `audience`, and the rule rejects it. This protection is the reason to set `audience` to exactly the value that the workload asks the metadata server for.
3. *A token from a replacement account created with the same email after the original was deleted.* The address matches, but Google never reuses unique IDs, so `sub` fails.
4. *The service's token requested without `format=full`, which lacks `email`.* The rule lists `claims.email` next to `claims.sub`, which means both the stable ID and the readable address have to match, so this token fails too.

Only the first token yields a Claude API access token.